# Code review: an `allowedEgressHosts` change for Claude Desktop (3P)

The proposed value targets a third-party (3P) deployment on Claude Desktop v20.3155.1 (2026-12-24), which introduced these entry forms:

```json
"allowedEgressHosts": [
  {"host":"*","tools":["WebFetch"]},
  {"host":"$packageManagers","surfaces":["claude","code"]},
  "none.invalid"
]
```

**The entries.** The first lets chats and tasks open public pages. The second lets commands reach GitHub, npm and similar hosts. The list has no plain host, so `"none.invalid"` is there to keep the rest closed. Please hold the merge until every device has updated.

**Charts.** The description says that Claude's charts and diagrams should load outside libraries. From v20.3155.1 they can load libraries, maps, and fonts from cdnjs, jsDelivr, unpkg, esm.sh, and Google Fonts, on the condition that `allowedEgressHosts` is `*` or lists those sites. This value isn't `*` and doesn't name them, so add them if you want that.

**Built-in browser.** Our `builtinBrowserDefaultDomainPolicy` is `block`. The same release let an allowed page load scripts and images from other sites and send them data. The way to limit that is to list the hosts we accept, along with our allowed sites, in `allowedEgressHosts`. The cost is that Claude's commands can reach those hosts too.

**One more setting to look at.** `builtinBrowserEnabled` is `true` for us. Since v20.3155.1, when no connector can do a step of a task, Opus, Sonnet, and Haiku 5.5 and later do it on the app's site in the browser. Any site that Claude should stay off belongs in `builtinBrowserBlockedDomains`.